**Q: Shouldn't I hide my file-upload tool from `tools/list` when the request doesn't declare the files extension?**

No. For any account that you show the tool to, include it in every `tools/list` response, even when the request doesn't declare the experimental `io.modelcontextprotocol/files` extension that Claude connectors use for file transfers.

The check happens on each `tools/call` instead. A call of MCP revision 2026-07-28 can declare `upload`, `download`, both, or neither in `params._meta`, and you treat a call of an older revision as declaring neither. Read that declaration every time. If your server advertises `upload`, the call doesn't declare it, and a file argument has a `size` above 0 and no `data` (inline bytes), return error `-32021` and don't run the tool.